A home-renovation assistant chats with owners across months of tiling, wiring and paint decisions. Its developer trims old turns with a homemade script that regularly throws away measurements Claude needs later.

Compaction on demand lets the app ask Claude for a summary instead. On Amazon Bedrock's `bedrock-runtime` endpoint it is a beta limited to supported models, and it must be called through the InvokeModel API. The Converse API is not an option for it.

The summary request sends the `compact-2026-09-04` beta, and its response holds one `compaction` content block. The conversation then continues from that summary.

The beta is not a one-time switch. Every later request that includes the `compaction` block must send `compact-2026-09-04` the same way. Before building on the feature, the developer should confirm that the chosen model is listed for it under Amazon Bedrock (`bedrock-runtime`).